**`/mnt/session/uploads/` and `/mnt/session/outputs/`**

`/mnt/session/uploads/` is the directory where a Claude Managed Agents session mounts files inside its container. Each file lands at `/mnt/session/uploads/<mount_path>`, so a `mount_path` of `calc.py` gives `/mnt/session/uploads/calc.py`. This location is read-only. Before the agent can edit a mounted file, it has to copy it into a writable directory such as `/mnt/user` or `/tmp`. A second directory, `/mnt/session/outputs/`, is the place for anything that should be retrieved later, such as the final version of a fixed file.